**Q: Checking what changed recently can find the root cause, but it gets hard once many services are deploying every day. Is that a fair reading of Anthropic's view?**

That is a fair reading. In "Fix software bugs faster with Claude" (October 2025), Anthropic says thorough review of recent commits, dependency updates and configuration changes can identify root causes. The work means digging through Git histories, pull request discussions and deployment logs for modifications that coincided with the issue. Anthropic names two difficulties. Modern deployment sends dozens of changes to production daily across multiple services, and complex issues span repositories and depend on interactions between modifications that seem unrelated.